Whether Code asks for approval or refuses outright depends on Auto mode block rules. This applies in Claude Desktop 19.9903.1 or later on an LLM gateway, once Claude Code's built-in safety check has ended for all organizations, to local and SSH-host Code sessions that would have fallen back to that check. Without block rules, each action needing review waits for the user's approval. With them, such actions are refused, since nothing but a safety check can apply the rules. The session signals this state with a notice starting `Auto mode can't check actions in this session`.